**"Lay the groundwork" in AI Fluency for Scientists**

"Lay the groundwork" is the opening part of AI Fluency for Scientists, a beta course on Claude Academy. It advises doing two things before you give an AI your work: plan how you will collaborate with it, and decide which data you feel comfortable sharing. Learners finish it with an understanding of different approaches to collaborating with AI and a set of rules for what they want to share.